**What's brightline.md in the cwc-workshops repo?**

It is a seed memory entry for Deal Desk, a Claude Managed Agents workshop sample in Anthropic's GitHub repository anthropics/cwc-workshops, located at `production-ready-agent/seed/memories/brightline.md`. In Deal Desk, a coordinator agent runs a multi-agent M&A research team and reads prior-deal lessons from a memory store, and this file supplies one of those lessons. Titled "Brightline Motion - WALKED (2025)", it describes a robotics integrator with $61M in revenue that the acquirer signed a letter of intent for and then abandoned. The deal is made up: the workshop README states that all companies and financials are fictitious.